**Q: My app already calls Claude with a Developer API key. Isn't that also what a script uses to manage the organization?**

No, those are different credentials for different jobs. A Developer API key calls Claude in one workspace or several. A program that manages the organization uses Admin API keys and tokens instead, and these cover both kinds of organization: Claude Console (for building with the Claude API) and Claude Enterprise (for using Claude apps such as claude.ai).

The keys behave a little differently on each side. A Console Admin API key manages the whole Claude Console organization, and only admins create one. An Enterprise Admin API key manages a Claude Enterprise organization through the APIs that its scopes cover.